Printing everyone in a Claude Enterprise group from Python takes one call and one loop. You need the group's ID and an Enterprise Admin API key permitted to read groups, meaning it carries `read:rbac_groups`. The loop reads each person's `email` and `user_id`, and only current members of the enterprise's organizations show up. The Anthropic Python SDK method that supplies them, found in the beta namespace, is `client.beta.organization.rbac_groups.members.list`.

```python
client = anthropic.Anthropic()

group_id = "rbac_group_01UvWxYzAbCdEfGhIjKlMn"
members = client.beta.organization.rbac_groups.members.list(group_id, limit=100)

for member in members:
    print(f"{member.email} ({member.user_id})")
```